**Q: Stuck on an `ant` release older than 2.17.0. I misspelled the name in `ANTHROPIC_PROFILE`. Surely it falls back to my active profile?**

It doesn't. Before 2.17.0, the `ant` CLI for the Claude API skips a nonexistent profile named in `ANTHROPIC_PROFILE` without printing any note, and it does not try the active profile afterwards. If there is also no API key, auth token, Workload Identity Federation variables or cloud platform settings, the request goes out with no credential at all, even though a working login is saved on disk.

Compare the variable with the names that `ant profile list` prints and fix the spelling. From 2.17.0, `ant` reports this mistake as an error, unless `ANTHROPIC_API_KEY` or `ANTHROPIC_AUTH_TOKEN` is set.